# Worked example: building one theme in a `/research-synthesis` report

The research-synthesis skill in Anthropic's Design plugin (repository anthropics/knowledge-work-plugins) gives every key theme the same four-part layout:

```markdown
#### Theme 1: [Name]
**Prevalence:** [X of Y participants]
**Summary:** [What this theme is about]
**Supporting Evidence:**
- "[Quote]" — P[X]
- "[Quote]" — P[X]
**Implication:** [What this means for the product]
```

Take the usability finding that the skill itself uses as an illustration: "5 of 8 users clicked the wrong button".

**Prevalence.** The count fits the X of Y form directly: 5 of 8 participants. This follows the skill's tip to quantify where possible. The skill calls "Most users" vague and "7 of 10 users" specific.

**Summary.** This line says what the theme is about. Another tip applies while writing it: separate observations from interpretations. The count of wrong clicks is an observation, whereas "The button placement is confusing" is an interpretation.

**Supporting Evidence.** Direct quotes go here, each attributed to a participant by number in the form P[X]. The skill recommends raw quotes because participants' own words make insights credible and memorable.

**Implication.** The last line states what the theme means for the product.

A further check is available when a user feedback tool (placeholder `~~user feedback`) is connected. In that case the skill tells Claude to cross-reference themes such as this one with real user complaints and requests, and to supplement the research data by pulling support tickets, feature requests and NPS (Net Promoter Score) responses.